# How to set up the database and a first upstream for a local Claude apps gateway

These steps fill in two of the five required sections of `gateway.yaml` for development on your own machine: `store` and `upstreams`. The file also needs `listen`, `oidc` and `session`, which are not covered here.

**1. Start a disposable database.** The gateway stores device grants and rate-limit counters in PostgreSQL. A throwaway container is enough for local development, and this command is meant for that purpose only:

```bash
docker run --rm -p 127.0.0.1:5432:5432 -e POSTGRES_HOST_AUTH_METHOD=trust postgres
```

**2. Point `store` at it.** Set an environment variable to a `postgres://` or `postgresql://` URL for the container and reference it from `postgres_url`, the one field that `store` requires. Give the URL a single host, because a comma-separated host list is not supported.

**3. Add an Anthropic API upstream.** An upstream is a destination for inference. The smallest Anthropic entry needs only an API key created in the Claude Console. You can omit `base_url`, which defaults to `https://api.anthropic.com`.

```yaml
store:
  postgres_url: ${POSTGRES_URL}

upstreams:
  - provider: anthropic
    auth:
      api_key: ${ANTHROPIC_API_KEY}
```

**4. Start the gateway.** Both variables must be defined, or boot fails.

```bash
claude gateway --config /path/to/gateway.yaml
```

Position starts to matter once you add a second entry to `upstreams`. The list is ordered: a request goes to the earliest entry that resolves the requested model, and an entry is passed over when its `groups` list excludes the developer making the request.